**Our MCP server moved to a new URL. I assumed I could patch the URL on the stored credential like any other field. Can't I?**

That field can't be patched. On a Claude Managed Agents (beta) vault credential, four structural fields are locked after creation: `mcp_server_url`, `secret_name`, `token_endpoint` and `client_id`. A vault is the collection of credentials for one end user.

To change any of the four, archive the existing credential and create a new one with the right value. Archiving is `POST /v1/vaults/{id}/credentials/{cred_id}/archive`. It purges the secret payload, so have the secret ready to supply again. It also frees the credential's key (`mcp_server_url` or `secret_name`) for a replacement, which matters when you keep the same URL and change only `client_id` or `token_endpoint`.